**Finding a workflow's script file and task ID**

Needing the saved `.js` path or the task ID of a Claude Code dynamic workflow means parsing text, since both are written out in plain words after `Script file:` and `Task ID:`. Treat such pattern matching as a demo shortcut; the wording is not a stable API. In the Python Agent SDK, the text comes from the `Workflow` tool's result, delivered as a `ToolResultBlock` within a `UserMessage`.

```python
if isinstance(msg, UserMessage):
    blocks = msg.content if isinstance(msg.content, list) else []
    for block in blocks:
        if isinstance(block, ToolResultBlock):
            text = block.content if isinstance(block.content, str) else str(block.content)
            path = re.compile(r"Script file: (.+?\.js)").search(text)
            task = re.compile(r"Task ID: (\S+)").search(text)
```